**Got a prompt I can paste for an ad recap in Cowork?**

Point Claude Cowork at the folder that holds your platform exports, campaign brief and last period's recap deck, then paste this:

```
Analyze this campaign's ad performance and build the recap deck: what worked, what didn't, and what we change next time. Post a digest to the team Slack with the top three movers, and create a shared artifact I can refresh from the underlying data.
```

One prompt requests the analysis, the recap deck, a Slack digest limited to the top three movers, and a shared artifact you can refresh. It works even if the Marketing plugin isn't available to you.